The board meets next week, and Helen, the assistant corporate secretary, has been asked for material showing where legal follow-up on the recent acquisition stands. The deal's records live in a YAML file, and she needs something she can hand to other people.

Anthropic's corporate-legal plugin answers this in its integration-management skill, which describes its export as "the shareable format". The skill names three suitable uses: outside counsel, corporate development, or a board integration update. Helen's request is the third.

The export comes from Mode 5 and flattens the post-closing tracker, `integration-tracker.yaml`, into a CSV or a markdown table. To get a table of the workplan, consents and contracts together, the attorney runs:

```
/corporate-legal:integration-management --export --format table --section all
```

With no options, the command produces all sections as CSV.